**Porting budget-removal code to another SDK**

Code that lifts the cap of a Claude Managed Agents (beta) session can't be copied literally between languages. Go needs `Budget: param.NullStruct[anthropic.BetaManagedAgentsBudgetLimitParam]()`, and PHP passes `requestOptions: ['extraBodyParams' => ['budget' => null]]`. Java calls `.budget(Optional.empty())` and Rust calls `.budget(Nullable::Null)`. The shorter forms are `budget=None` for Python, `budget: null` for TypeScript, `budget: nil` for Ruby, `Budget = null` for C# and `--budget null` for the CLI. All of them stand for `"budget": null`, after which the session can't be given a budget again.